**Service Account or Human Credential: The Agentic Identity Spectrum Compared**

Anthropic Deputy CISO Jason Clinton describes agent identity as a spectrum and says that everything Anthropic deploys sits at one of its two ends.

| | System service account | Human credential |
|---|---|---|
| What it is | A self-contained, single-purpose, least-privilege identity that does exactly one thing for the business | An employee's own credentials, used through a chat interface or a personal agent harness on their laptop |
| Human involvement | No human identity is attached | The person at the keyboard is accountable for the outcome |
| Clinton's examples | An incident-response agent, a ticket triage agent, an autonomous code reviewer, Claude Tag | A chat interface, Claude Cowork |

Two Anthropic products illustrate the contrast. Claude Tag is a shared workspace agent: human teams collaborate with agents in shared workspaces like Slack by tagging in Claude. Clinton lists it among the system service accounts. Claude Cowork, a personal agent harness that an employee uses on a laptop, belongs at the other end. There the employee is accountable for what happens in the same way they are accountable for anything else done with their credentials.

The middle of the spectrum is the part Clinton warns about. It is the arrangement in which an agent carries a person's delegated identity into systems that person is not watching. Accountability becomes ambiguous there, and in his words, "Ambiguous accountability is how incidents become unexplainable."